A team is rewriting its log-triage command-line tool in Rust. The earlier Python version handed Claude a few functions and let the library call them, send back the results and repeat until Claude finished. The team searches the Rust SDK for the same convenience and finds nothing.

The Python convenience is the tool runner, a beta SDK feature for the Claude API that runs tools when Claude calls them, handles the request and response cycle, manages conversation state, and provides type safety and validation. It is available in the Python, TypeScript, C#, Go, Java, PHP and Ruby SDKs. The Rust SDK has no tool runner.

Rust developers write the manual tool-use loop instead, in which the program itself handles tool calls, tool results and the conversation. The manual loop is also the recommended route in other languages when a product needs human-in-the-loop approval, custom logging or conditional execution.